A project manager moves to her employer's third-party (3P) deployment of Claude Desktop and expects to rebuild her projects, skills and recurring tasks by hand. She has a Claude Desktop export from her earlier setup.

Import can do that work. Claude Desktop v4.23118.0 (2026-11-05) changed `claudeAiImport.enabled` so that Import also brings projects, memory, scheduled tasks, saved skills, uploaded plugins and some preferences from a Claude Desktop export. She has to confirm that the export is her own. The imported items don't all become active together. Memory and preferences apply at once, while tasks, plugins and skills arrive turned off. If her daily scheduled task doesn't run after the import, she needs to turn it on, and the same goes for each skill and plugin she wants.